Staying on a 4-series Claude model doesn't rule out schema-defined JSON, provided the ID is one of six. Two carry date suffixes, `claude-haiku-4-5-20251001` and `claude-opus-4-5-20251101`. The other four are `claude-sonnet-4-6`, `claude-opus-4-6`, `claude-opus-4-7`, and `claude-opus-4-8`. Each of them supports structured outputs, with the caution that certain rules and limits are different on Claude 5.5 and earlier models.